**Does the job-post-builder offer letter only work for salaried staff? The person I'm hiring is paid by the hour.**

It handles both. In the offer letter template of the job-post-builder skill, part of Anthropic's Small Business plugin, the Compensation section gives starting base pay through the field `<ANNUAL SALARY OR HOURLY RATE>`, so an hourly figure fits as well as a yearly one. The same sentence states how often the pay arrives, with a choice of bi-weekly, semi-monthly or monthly, in accordance with the company's standard payroll schedule. The field reference table at the end of the template describes the pay field as "Confirmed comp — verify with HR". The number in the letter should therefore be the confirmed compensation, checked with HR.